**Q: Strange one. We sign in to Claude for M365 with Claude accounts and have IP allowlisting on. Everything in the add-in works except work across apps. The firewall already permits `bridge.claudeusercontent.com`. Ideas?**

Check which address that traffic leaves your network from. `bridge.claudeusercontent.com` is the WebSocket bridge for work across apps, and Anthropic compares each connection to it against your organization's Claude IP allowlist, based on the address the connection arrives from. Permitting the domain outbound is therefore not enough. If your proxy sends that domain's traffic out through an address missing from the allowlist, you get exactly this pattern: work across apps stops and the rest of the add-in carries on. The preferred fix is to route the domain through the same proxy egress as `claude.ai` and `api.anthropic.com`.